**Deciding whether to fix the ID or the credentials**

Before editing a project ID or a tag key ID, confirm that the request can reach project tags (beta) in the Claude Admin API. Keep the Admin API key and headers unchanged, and ask for the organization's list of tag keys. If that call is also "not found", the endpoints aren't available to you, and the cause lies in the beta header, the key's organization or access. If only the single-item call fails, verify its ID, or resend it when the project was just created. Both cases surface as `404`.